# Decision guide: is my MCP Events push subscription still alive?

A client using `events/stream`, the push delivery request of the MCP Events extension (SEP-3415, created 2026-10-05, Final), receives several signals that look like trouble. Only some of them mean that the subscription is gone. The SEP records the design as accepted, and later changes appear in the current MCP specification.

| What arrives | Meaning | Subscription state |
| - | - | - |
| An immediate JSON-RPC error (`NotFound`, `Forbidden`, `InvalidParams`, `Unsupported`) | The subscription was invalid | No stream was opened |
| First `notifications/events/active` | Confirmation with `cursor`, `truncated` and granted `heartbeatMs` | Open, and events follow |
| `notifications/events/error` | A recoverable failure | Active |
| Another `notifications/events/active` with `truncated: true` | A gap in events | Active, with a new cursor |
| `notifications/events/terminated` | The subscription has ended | Ended |

**Recoverable failures.** One failed upstream fetch produces a message like the following. The server retries and resumes, and the stream stays open.

```json
{"jsonrpc":"2.0","method":"notifications/events/error","params":{"error":{"code":-32603,"message":"UpstreamError","data":{"reason":"Gmail API 503"}},"_meta":{"io.modelcontextprotocol/subscriptionId":1}}}
```

**Gaps.** A cursor is the opaque position from which a client resumes. When it falls outside the upstream's retention window, the server does not treat that as an error. It issues a fresh confirmation and keeps delivering.

**The final result.** `StreamEventsResult` is the response to the original request, and it mirrors the core `SubscriptionsListenResult`.

```json
{"jsonrpc":"2.0","id":1,"result":{"resultType":"complete","_meta":{"io.modelcontextprotocol/subscriptionId":1}}}
```

It holds nothing beyond `resultType` and the subscription ID. On Streamable HTTP it appears only when the server initiates the close, and on stdio the server may send or omit it. Clients MUST NOT depend on receiving it, so cleanup logic should not wait for it.